Mei is an identity engineer writing an internal wiki entry on how Claude fetches a colleague's calendar. She has reached the part about tokens and needs to state what the hosted server receives and how long it keeps it.

For the remote Microsoft 365 connector in Claude Desktop on 3P, two tokens are involved in a request. Claude Desktop sends its delegated access token, which represents the signed-in user, to Anthropic's connector service with each request. The service exchanges that token on-behalf-of the user for a short-lived Microsoft Graph token and makes the Graph call for that user.

Neither the desktop's access token nor the Graph token is persisted server-side beyond the request. Mei can add that the data itself passes in transit through Anthropic's infrastructure, which is based in the United States, and that Anthropic does not collect or store data that transits the server.